The service desk at a county IT department keeps a laminated card telling developers which sign-in option to pick when the terminal assistant starts. People still choose the wrong one.

A required key in Claude Code's managed settings for Claude for Government removes the choice. With `forceLoginMethod` set to `"gateway"`, Claude Code replaces its sign-in choices with a single **Cloud gateway** screen:

```json
"forceLoginMethod": "gateway"
```

The screen connects to the address in `forceLoginGatewayUrl`, which is also required, as is the `env` block. The settings are enforced only from a system file, a macOS configuration profile, or a machine-level Windows policy. Delivering them before users first start Claude Code means the first launch opens **Cloud gateway**. The command-line tool is in early access in Claude for Government and needs version 2.1.336 or later.